# Scenario: a day in a client channel with Claude Tag set to Channel only

A design team shares `#acme-launch` in Slack with Priya, a client who joined as a guest. The channel's **How should Claude work in channels with guests** setting is **Channel only**, the **New** Claude Tag version answers there, and **Respond automatically** is on, its default.

**Morning.** Tom, a workspace member, posts a scheduling question without mentioning Claude. The message still reaches Claude, which may reply on its own. Priya then posts a new top-level message with no mention. Because it sits outside any thread Claude is part of, Claude receives it as context and not as a request.

**Midday.** Priya writes `@Claude` with her question, and Claude answers; her follow-up in that thread gets an answer too. The replies follow the channel's instructions and the instructions in a bundle attached directly to the channel. Since Priya reads and responds to those replies, the admin wrote both sets of instructions as text visible to everyone in the channel, guests included.

**Afternoon.** A tool request needs approval, and Priya clicks approve. Nothing is granted, because a guest can't approve tool or permission requests. She also can't restart, mute, fork or stop the session.

**Late afternoon.** Tom asks Claude to publish the timeline as an artifact, a web page hosted on claude.ai. Claude doesn't publish artifacts while a guest is present, so Tom repeats the request in a channel without guests.

**Next week.** The team wants fewer unprompted replies and turns **Respond automatically** off for `#acme-launch`. Claude then replies only to @-mentions and in threads it's already part of.